**Will Anthropic publish a new version date before Claude's stream starts emitting a new kind of event? I'd like to plan our releases around that.**

Not necessarily. Streaming event types are an enum-like output value, a value taken from a set of named variants, and Anthropic may add variants to such values within an existing Claude API version. A new event type can therefore reach a client whose `anthropic-version` header has stayed exactly the same.

Version dates are not a reliable signal for this, so write the stream handler to cope with an event type that it doesn't recognize. The reassurance on the other side is that Anthropic generally will not break your usage if you use the API as documented in its reference.